# Briefing: Separate Zoom MCP Servers and the File Tools

**Subject.** This briefing covers server endpoints and file-tool failures as described by the MCP error reference in the Zoom plugin, a partner-built Claude plugin in the anthropics/knowledge-work-plugins repository.

**Endpoints.** The reference treats three MCP servers as separate surfaces:

- Zoom MCP server: `mcp-us.zoom.us/mcp/zoom/streamable`
- Zoom Docs MCP server: `mcp.zoom.us/mcp/docs/streamable`
- Whiteboard MCP server: `mcp-us.zoom.us/mcp/whiteboard/streamable`

Questions about Whiteboard-specific auth, scopes and identifier mapping go to the plugin's dedicated Whiteboard MCP skill.

**Why the split matters.** Calling the wrong server surface is one of two listed causes of error `-32602`, whose message reads `Can not found tool: ... in this MCP Server`. The other cause is a wrong tool name. In both cases the fix is to re-run `tools/list` and take the current live tool names for the endpoint in use.

**Scopes seen in testing.** Scopes are named permissions on a token. The missing-scope error for `get_file_content` named `docs:read:export`. For `create_file_with_content`, the scope `docs:write:import` worked with user OAuth, whereas a server-to-server (S2S) runtime error surfaced `docs_import:write` aliasing.

**A failure inside a successful call.** Success at the MCP protocol layer does not rule out an error, because some tools put a downstream Zoom API validation error in the result payload. When `create_file_with_content` receives an invalid parameter value, a bogus `parent_id` being the example given, it can report `Upstream API returned error status code: 400 ... "message":"invalid param"`. The response is to fix the argument value and retry the call.